**Incident review: the glossary entry that disappeared**

*Background.* An internal editor lets staff revise the glossary that a support agent keeps at `/glossary.md` in a Claude Managed Agents memory store, a set of text files that persists across sessions (public beta; the Python SDK sets the `agent-memory-2026-07-22` header automatically).

*What happened.* Two editors opened the glossary a minute apart. The first added a term and saved. The second, still working from the older text, fixed a typo and saved afterward, and the new term vanished from the current content. The save handler sent a bare update:

```python
client.beta.memory_stores.memories.update(
    memory_id, memory_store_id=store.id, content=edited_text
)
```

*Cause.* Nothing in that call tied the write to the text that the editor had read. `memories.update` accepts a `precondition` for exactly this read, modify, write-back cycle, and the handler omitted it.

*Fix.* The editor now keeps the hash from the read that opens the document. `retrieve` includes content by default (`view="full"`), so one call supplies both the text and the hash:

```python
# when the document is opened
mem = client.beta.memory_stores.memories.retrieve(memory_id, memory_store_id=store.id)
print(mem.content)

# when the editor saves
client.beta.memory_stores.memories.update(
    mem.id,
    memory_store_id=store.id,
    content=edited_text,
    precondition={"type": "content_sha256", "content_sha256": mem.content_sha256},
)
```

The hash has to be the one from the memory that was read before editing. `content_sha256` is the only precondition type that the API supports.

*Behavior after the fix.* In the same sequence, the second save gets a `409` with `memory_precondition_failed_error`. Resending that request would repeat the stale hash, so the handler calls `retrieve` again, shows the editor the current glossary, and retries with the edit applied to the fresh text and the new hash.